**Claude Code settings file syntax: strict JSON**

Claude Code settings files, such as `~/.claude/settings.json` and `.claude/settings.json`, are strict JSON. A `//` comment counts as a syntax error, and so does a trailing comma. Claude Code reports a file with either problem as a Settings Error the next time it starts. Once you have saved an edit, run `/status` inside Claude Code to confirm that the file loaded. The `Setting sources` line on the **Status** tab lists the sources in use and skips empty files.